**Q: The calculator in the Claude Cookbook "Tool evaluation" recipe uses Python-style syntax, so I figure `round()` is available for the "2 decimal places" tasks?**

It isn't. The example calculator tool in that recipe (September 2025) uses Python's `**` operator, but it does not support `round()`, `int()`, `math.floor()` or other `math` module functions. The mortgage task in the sample report shows the result (the recipe's Python agent loop sets the model to `claude-sonnet-4-6`). The agent computed a monthly payment of 1,013.3706196517716, tried `round()`, `int()` and `math.floor()`, and found that none was available. It then rounded the value to 1,013.37 manually, which matched the ground truth `1013.37`. Its feedback listed the missing functions as a limit on the tool's usefulness.